IDC Quanta, the technology intelligence platform of IDC Research (IDC), gives Claude the same data and definitions an IDC analyst works from, according to Anthropic's October 28, 2026 article on IDC. The article draws a consequence from this: a market share or growth rate in Claude's answer matches what IDC would publish. It adds that each answer cites the IDC document or dataset it came from.